Roughly 5-10 minutes per model is the time that Anthropic's Picking the Right Model workshop materials give for running a 20-task slice of one τ-bench domain. The workshop's sweep exercise repeats an eval across several models and inference settings, and attendees without an eval need a substitute. The workshop's setup guide calls this domain a good stand-in because it is small enough to finish in that time. It is the `airline` domain in tau2-bench.